To catch bugs and anomalies in production code before they escalate, a team at the cloud security company Wiz was building a monitoring agent powered by Claude when Anthropic published its customer story. The team had already linked its monitoring systems to a coding tool through custom MCP connectors, for detecting and debugging issues in production and test environments. Wiz engineers rely on the same tool for learning unfamiliar codebases, code review, and planning architecture and features. Developers run several instances in parallel, one per feature, and some have left traditional IDEs to work primarily through it. The tool is Claude Code.